An MCP gateway that receives agent identity tokens from a self-hosted Claude Managed Agents server should call each tool with its own credential and never pass the token on. The token is a short-lived JWT naming the agent, which the gateway checks against your published public keys. Whoever holds it can act as the agent at its audience until it expires.